Picking up a paused web search turn on the Claude API depends on how the request was configured. The API signals the pause of a long-running search turn with `stop_reason: "pause_turn"`, and normally the paused assistant message is sent back unchanged. One beta feature changes the procedure: the follow-up uses a resumption token, and a follow-up that turns the feature on while omitting the token can return a 400 error. That feature is Resumable Messages.